**The `sources.reply_mode` schema on a Claude Tag Slack channel**

The Anthropic Terraform provider, which is in public beta and may introduce breaking changes, manages an Anthropic organization and its Claude Managed Agents resources as code. One of its resources, `anthropic_beta_claude_tag_slack_channel`, represents a Slack channel set up for Claude Tag. Among that channel's settings is `reply_mode`, and the resource has a matching nested block named `sources.reply_mode`.

That block contains six attributes, all of them read-only: `default`, `slack_channel`, `slack_default`, `slack_grid_channel`, `slack_parent_channel` and `slack_workspace`. The same six names appear under `sources.instructions` and `sources.model`. Two of them, `default` and `slack_default`, have nested schemas with no fields listed. The other four carry identifiers.

Two of those four use the same field name. Under `sources.reply_mode.slack_channel`, the read-only string `slack_channel_id` is the channel's identifier. Under `sources.reply_mode.slack_parent_channel`, a read-only string that is also called `slack_channel_id` is the parent channel's identifier. Both values start with `slch_`, so the prefix does not tell them apart, and the enclosing attribute shows whether the value refers to the channel or to its parent.

The workspace entry has its own field and prefix. `sources.reply_mode.slack_workspace` exposes the read-only string `slack_workspace_id`, which is the workspace's identifier and starts with `slws_`.

The full paths for these three strings are:

```
sources.reply_mode.slack_channel.slack_channel_id          # starts with slch_
sources.reply_mode.slack_parent_channel.slack_channel_id   # starts with slch_
sources.reply_mode.slack_workspace.slack_workspace_id      # starts with slws_
```